To look up a Claude API service account from a shell, put an OAuth access token scoped `org:admin` into the variable used for the bearer header. The token comes from `ant auth login --scope org:admin` or a workload identity federation rule. Although the variable below is called `$ANTHROPIC_API_KEY`, an Admin API key in it is not accepted.

```bash
curl https://api.anthropic.com/v1/organizations/service_accounts/$SERVICE_ACCOUNT_ID \
    -H 'anthropic-version: 2026-10-21' \
    -H "Authorization: Bearer $ANTHROPIC_API_KEY"
```

This command calls the Get Service Account endpoint.